**Q: I'd guess a Claude Science skill built by our oncology team would mostly carry over to immunology. Am I being too optimistic?**

Your guess matches what Anthropic's Claude Science adoption roadmap says. Skills, such as a lab pipeline wrapped so that future sessions inherit it, compound across groups because so much computational biology shares structure. Its example is that a single-cell skill built in oncology is most of the way to one built in immunology.

At the scale phase, the roadmap expects three results. New hires start on day one with the lab's encoded pipelines rather than building them from scratch. Skills are shared across therapeutic areas. And "can someone help me run this" requests to the bioinformatics core decline.